**Q: Say we have 100K tokens cached and have to switch Claude models after a refusal. What's the damage, with and without the token?**

Take a fallback model whose input price is $5 USD per million tokens. Caching those 100,000 tokens again on that model costs $0.625 USD without a fallback credit token. With the token, the same tokens cost $0.05 USD, because they are billed as cache reads.

The token comes from fallback credit, a Messages API beta (`fallback-credit-2026-07-01`): the refusal returns it and your retry sends it. Treat the two dollar amounts as one worked example. The price of a cache read differs by model, so compute your own numbers from your fallback model's prices. The refusal and the retry's other tokens are billed as usual on top.